Sharing projects and controlling their visibility, extending Claude's capabilities through connectors, and letting Claude search the web are all things a university can choose to use. The choice rests with the account's administrators, who configure what they pick once the plan is started. Project visibility and sharing, connectors, and web search are among the Education features of Claude for Education.